`connection_pool` is the gem that the Anthropic Ruby SDK relies on to pool its connections to the Claude API. It works alongside `net/http`, the part of Ruby's standard library that the SDK uses as its HTTP transport. The division is simple: `net/http` sends the HTTP requests, and `connection_pool` handles the pooling of connections.